**My company has a Claude Enterprise plan, so I assume Claude Duet comes with it. Where do I switch it on?**

There's nothing to switch on, because Claude Duet isn't available on Enterprise plans yet. Anthropic plans to bring it to those plans later. During the research preview, three things are required to use Claude Duet. You need a Pro, Max, or Ultra plan. Your Claude account has to be in the US, India, Indonesia, Brazil, or Japan. You also need an invitation, which can come from the waitlist or from someone who already uses Claude Duet. All three conditions apply together, so an eligible plan in an eligible country still isn't enough without the invitation.